Nadia builds a contract-review tool for a small legal team. Every time a lawyer asks a new question about the same forty-page agreement, her code sends the whole agreement to Claude through Amazon Bedrock again. The bill keeps climbing, and each answer takes as long as the first one did.

Prompt caching is the feature that fits her situation. When Claude on Amazon Bedrock processes a message, prompt caching stores the computational work it did, so that a follow-up request can reuse that work. Later requests then run both cheaper and faster.

The benefit has a condition: it appears only when the same content is sent repeatedly. Nadia's long agreement qualifies because it goes out unchanged with each question, provided the questions arrive within the cache's 5-minute life. She must also mark the content with a cache point, written `{"cachePoint": {"type": "default"}}`, since caching is not automatic.